**What fields does the Claude API's `task_budget` object take, and do I have to send how much is left?**

The `task_budget` object belongs to the task budgets beta (header `task-budgets-2026-03-13`) and goes inside `output_config`. It has three fields:

- `type` always takes the value `"tokens"`.
- `total` is how many tokens Claude may spend over the agentic loop, with thinking, tool calls, tool results, and output all included.
- `remaining` is optional and holds the part of the budget carried over from a prior request.

You do not have to send the amount left. When `remaining` is omitted, it defaults to the value of `total`, so this object is complete as written:

```json
{"type": "tokens", "total": 64000}
```